A code reviewer checking a Python worker for a self-hosted Claude Managed Agents environment sees this line and no other use of the key:

```python
async with AsyncAnthropic(auth_token=environment_key) as client:
```

The setup is incomplete. The same `sk-ant-oat01-...` environment key has a second destination, the SDK helper that runs the poll and tool-execution loop. That helper is `EnvironmentWorker`, and it accepts the key as `environment_key=`. The camel-case spellings for TypeScript are `authToken` on the client and `environmentKey` on the worker.